**Which MCP Inspector backend routes need auth, and what header do I send? Also, does my container health check need the token?**

In MCP Inspector v2, each route under `/api/*` on the web backend demands a per-launch bearer token in this header:

```
x-mcp-remote-auth: Bearer <token>
```

Nothing outside `/api/*` is gated by the token. The page, its static assets and `GET /healthz` are all served without it, so your health check needs no credentials. The `/healthz` route exists for container and orchestrator probes, and its entire response is:

```json
{"status":"ok"}
```

One consequence of the ungated page deserves attention: the HTML served at `GET /` contains the token, so anyone able to load that page can read it.